When you want Claude Code to forget the conversation entirely and begin with a blank slate, summarizing is not enough, because a summary still carries earlier work forward. What the situation calls for is emptying the context, Claude's working memory, so that nothing from the previous session is remembered. One command wipes all of it and opens a fresh start:

```
/clear
```